Dazzer is a plugin in the Claude plugin marketplace. Its listing describes it as "a memory you and your team's AI tools read from and save to." The plugin does two things. It connects the user's AI to Dazzer, where the user signs in with a Dazzer account, and it adds Dazzer's rules for using that memory, packaged as skills.